# Preflight checklist: will every fallback model handle this request?

Server-side fallback (Claude API, beta) sends a refused request to models named in the `fallbacks` list. Some mismatches between the request and those models are absorbed quietly, while others are hard requirements. Run through this list before release.

- **Confirm the header.** `server-side-fallback-2026-07-01` takes both a list and `"default"`. The earlier `server-side-fallback-2026-06-01` takes lists only and answers `"default"` with a 400 error. Other `server-side-fallback` betas reject `fallbacks` with a 400 error.
- **Find settings that a model doesn't support.** Under the 2026-07-01 beta, `thinking`, `speed`, `output_config.effort` and `output_config.task_budget` come from the entry first, then from the request when the model supports the value, and finally from the model's default without an error. Under 2026-06-01, unsupported `thinking`, effort or task budget gives a 400 error, and the remedy is to set the whole field on the entry.
- **Don't count on the response to reveal a default.** Of the resolved settings, only speed is reported, in `usage.speed`.
- **Read each entry's `output_config` with the header in mind.** It is combined field by field under 2026-07-01. Under 2026-06-01 it replaces the request's object, and `null` counts as not set.
- **Look for `system` messages.** Mid-conversation changes need all listed models to support them, which excludes Claude Sonnet 5. Per-message effort is delivered as a `system` message and has the same condition. Claude Opus 4.8 ignores per-message effort and reports no error.
- **Size the images.** Those with `"oversized_image": "error"` are tested against each listed model before the first attempt, and resizing to the error's target size satisfies all of them. With `"default"`, a model that would resize the image is dropped.